`pandadoc-followup-list` belongs to the PandaDoc plugin for Claude and deals with documents that are still out for signature. Its Claude marketplace listing describes a sequence: the skill sweeps those documents, ranks them by how long they have been waiting and by what they are worth, and drafts a follow-up message for each one. Sending the drafts as PandaDoc reminders is the step that comes afterwards.